**Q: Does choosing Hosted on Anthropic instead of Hosted on Azure change whose terms apply to Claude in Microsoft Foundry? I'd guess each option uses only its host's terms.**

That guess is mistaken: two sets of terms apply under either hosting option. Anthropic's data use terms, at https://www.anthropic.com/legal, apply to the Claude calls you make through Microsoft Foundry. Microsoft's terms also apply, covering your use of Foundry.

A Hosted on Anthropic deployment is therefore still subject to Microsoft's terms, and calls to a Hosted on Azure deployment are still subject to Anthropic's. On the Anthropic side, read the Commercial Terms of Service and the Data Processing Addendum, or your negotiated agreement with Anthropic if you have one that covers Foundry.